"I asked for ten people and got the whole company," says a developer at a language-exam prep site. His Python script was meant to peek at a few accounts in the team's Anthropic organization, and it printed every one of them.

The script is working as designed. It lists members with the Claude Platform Admin API, available under `client.beta.organization` in SDK releases from August 26, 2026 on:

```python
for user in client.beta.organization.users.list(limit=10):
    print(f"{user.id}: {user.email} ({user.role})")
```

In the Python SDK the returned iterator fetches more pages by itself, so `limit=10` sets how many members arrive per page and puts no cap on the total. A full roster therefore needs no paging code. To look at only ten, he has to break out of the loop himself. The default client authenticates with an Admin API key (`sk-ant-admin...`) read from `ANTHROPIC_API_KEY`.